`bundle init` begins the Bundler setup for a first Claude API call from Ruby, and `bundle add anthropic` then installs the Anthropic Ruby SDK. The script, `quickstart.rb`, loads the SDK with `require "anthropic"` on its first line. It sends the request through `client.messages.create`, supplying a model constant, `max_tokens` and a list of messages.

```bash
bundle init
bundle add anthropic
```

```ruby
require "anthropic"

client = Anthropic::Client.new

message = client.messages.create(
  model: Anthropic::Model::CLAUDE_OPUS_5_6,
  max_tokens: 1000,
  messages: [{role: "user", content: "What is grid storage?"}]
)
```